**Which failures get a second try from the Anthropic Python SDK out of the box? I figured rate-limit errors would just be raised right away.**

Rate-limit errors are retried too. With default settings, the Anthropic Python SDK repeats a failed Claude API call up to two times, so a single call can make three attempts in total. These failures qualify:

- connection errors
- timeouts
- 408 Request Timeout
- 409 Conflict
- 429 Too Many Requests
- 5xx server errors

You write no code to get this behavior. One override applies: when a response carries an `x-should-retry` header set to `true` or `false`, the SDK obeys the header and not the status code. The `max_retries` option, which defaults to 2, changes the count or disables retries.